**`/plugin marketplace list` after a source mismatch**

Run `/plugin marketplace list` in a Claude Code session as the first step when you want the declared source after an add fails because it doesn't match its `extraKnownMarketplaces` entry:

```text
/plugin marketplace list
```

Claude Code registers marketplaces (plugin catalogs) declared in settings on its own. If the list shows the name, the marketplace is already registered and you have nothing to add.